"Who's using this" is the part of the privacy-legal practice profile template, in Anthropic's claude-for-legal repository, that records the user's role. The role takes one of three values: "Lawyer / legal professional", "Non-lawyer with attorney access", or "Non-lawyer without attorney access". A second field, Attorney contact, can hold a name, a team, an outside firm or N/A, and it is filled in if the user is a non-lawyer.